**Quick sanity check on Compliance API pagination. I asked the Activity Feed for a page and got back fewer entries than I requested. Am I at the last page?**

Not necessarily. A short page in the Compliance API Activity Feed tells you nothing about whether more data follows. The Claude Platform release notes for December 8, 2026 warned that a page can hold fewer activities than the `limit` you sent, and they said to keep paging until `has_more` is `false`.

That warning came with the change that let Compliance API keys restricted to one organization read more of the Activity Feed. Use `has_more` as your only stopping condition: while it isn't `false`, request another page. A loop that compares the page's size to `limit` can quit early and miss activities.